Case bugs and grader bugs are the first suspects that Claude Platform's eval health checklist names for two odd result patterns in an eval (a scored test suite). One pattern is every variant, meaning every model, prompt or configuration being compared, scoring about 0%. The other is an item where a clearly weaker variant beats a clearly stronger one. A case bug is a flaw in the test item, and a grader bug is a flaw in whatever decides pass or fail. A task that is truly impossible, or a real inversion in ability, does occur but is the less common cause.